A hotel chain exposes its booking system to Claude Enterprise through an MCP tunnel running on three Docker Compose machines, with a server certificate the chain supplied itself. The operator corrected the first machine's settings, yet some calls keep failing.

The extra machines, called added hosts, are the place to look. On a Docker Compose install with your own server certificate, an added host whose `.env` holds a wrong domain or ID still takes calls and fails them. The operator corrects `TUNNEL_DOMAIN` or `TUNNEL_ID` in `.env` on every such host. If the tunnel ID is new, she also stores a connect token for the correct tunnel there, in `data/connect-token`, and then applies the change.

Where claude.ai marks the tunnel as research preview (**Beta** badge, **Beta token**, or no **Connect tokens** section), this requires release 3.0.0 or later.